**Q: Just confirming: in the On-Call Kit's feature-flag example, a person changes the flag, not Claude?**

Correct. In the fictional web-shop example in Anthropic's oncall-kit repository, Claude's diagnosis for incident INC-372 ended with a ramp plan, meaning a proposal to step a feature flag down in stages. The new-checkout-flow flag would go 25% → 10% → 0%, with 10-minute holds, and the ramp would be aborted and the flag restored if the decline rate moved. The on-call engineer executed it by hand. The example sums up the division of work as "Claude wrote the plan; a human ran it."